Five hard requirements apply to the content of each document that Anthropic's `k12-lesson-plan-creation` skill produces for a teacher: brevity, everything matches, reading level and workload, sentence supports, and integrity. Before the skill has Claude write the lesson's common JSON file, it directs Claude to go through these rules completely. That happens at the opening of Step 5a, and the file that contains them is `references/output.md`.